A content endpoint exists for each of the three arrays on a Claude Compliance API chat message, and the array that lists an entry decides which endpoint to call. The value to pass for a Claude Enterprise chat is:

| Array | Value passed |
|---|---|
| `files` | `id` |
| `generated_files` | `id` |
| `artifacts` | `version_id` |

Get chat messages supplies these values. They should be handled as opaque strings, and the calls need a Compliance Access Key with `read:compliance_user_data`.